**A successful response can still hold failed thinking blocks**

No error from the Claude API does not prove that replayed reasoning matched its conversation. On a model such as Claude Haiku 5.5, a request may fail the preserved-thinking check, which compares each `thinking` block with the history sent before it, and still go through. To make those failures visible, send the `thinking-binding-controls-2026-08-01` beta header and leave `prefix_mismatch_behavior` out. The response then reports every block that failed without causing an error, one entry per block, under the name `thinking_mismatch_allowed`.